A first-year associate has never run an investigation of an acquisition target from start to finish and asks a colleague what order the work goes in. One answer is the workflow laid out in `dd-checklist`, a skill in the private-equity vertical plugin of Anthropic's anthropics/financial-services repository. It has five steps.

Step 1 scopes the diligence by asking the user about the target and the deal. Step 2 generates checklists for each workstream, tailored to the sector. Step 3 tracks the status of every item. Step 4 maintains a red flag summary, a running list of problems discovered along the way. Step 5 produces the output, which by default is an Excel workbook. Scoping comes first in that order, and the deal's size and complexity, gathered at that step, determine how deep the diligence goes.